"Best Practices for Government: Expanding Claude Across Your Department" is the title of a webinar that Anthropic listed for January 20, 2027, running from 3:00 to 4:00 PM GMT. Its intended audience is government departments that can already access Claude through their cloud provider and now want to bring it to their teams. The listing framed the session around the question such a department faces: "Where do you start?" Three Anthropic speakers were named: James Lowe and Aidan Patrick, each a Member of Technical Staff, and Nini Mishra of Public Sector Customer Success.